**Step 1 of the S&P Global tear-sheet workflow: Identify Inputs**

Step 1 of the workflow in the S&P Global tear-sheet skill (anthropics/financial-services) gathers up to four things before work proceeds. The first is the company, by name or ticker; a ticker alone is resolved to the full company name with an initial query, for example through the company info tool. The second is the audience. The third, optional, is a set of comparable companies. The fourth, also optional, is a page length preference, which overrides the default for that audience. Claude is told to ask when the user names no audience.